Claude in Chrome is a browser extension from Anthropic that lets Claude see the page the user is on and take actions in it. Those actions include clicking links, typing text, navigating between pages, and filling out forms. Claude does this work using the logins that the user already has.